# Troubleshooting Settings > Usage on Claude Enterprise

These entries apply to the personal usage page that members on usage-based Enterprise seats open in Claude on the web or Claude Desktop.

**My page looks nothing like a colleague's at another company.**
The view described here is for usage-based seats. Seat-based users get a different Settings > Usage page, as do users whose organizations have FERPA or HIPAA protections.

**This morning's work is missing from the hourly view.**
The hourly view shows when you used Claude this week, and recent usage can take a few hours to show up. Check again later.

**There is no comparison with last week.**
The two-week comparison appears only if you also used Claude last week.

**The hourly view, daily spend, and breakdowns are all gone.**
Your organization has probably turned off Member analytics, the setting that controls those details. With it off, you lose the hourly view, the weekly comparison, daily spend, and the breakdowns by product, model, and skill. Spend this month, any spend limits, and signed-in devices remain.

**"Spend by skill" doesn't include today.**
That section ranks your skills by estimated spend for the current month through yesterday. It and daily spend by product appear only for organizations on usage-based billing.

**My figures don't match the company invoice.**
They aren't meant to. Spend this month and daily spend measure usage as it counts toward your spend limit, so they aren't billed amounts and can differ from the invoice. Costs under "Spend by skill" are estimates, not what the organization is billed.